**Q: Our SEP was accepted before the MCP freeze started, so it's exempt from the freeze even though the PR isn't merged, correct?**

That is not correct. A Model Context Protocol release freeze applies to everything that is unmerged at the moment the freeze starts. A SEP (an MCP proposal) that was already accepted must follow the freeze like any other change, and so must one whose acceptance vote was still open at that point. This matters at soft freeze, 2.5 months before release, when included SEPs must be both Final and merged.

Work aimed at a future MCP release stays in proposal branches or pull requests until the current release is published.